A grant writer at a regional food bank has a report that takes many steps: gather last year's figures, match them to program notes, and draft a summary. Asking an assistant one question at a time leaves him planning every step himself and carrying each answer forward to the next.

Claude Cowork changes that division of labor by turning a conversation with Claude into a working session. The session has three parts. The grant writer describes the task, Claude plans and executes it, and the grant writer steers along the way. He might ask for a funder summary built from the program notes and figures, watch Claude plan and carry out the work, and step in midway to say that the youth program deserves its own section. Planning and execution belong to Claude, and the direction stays with him.